`inference.credentials.exchange.auth.secret_file` (`CMA_INFERENCE__CREDENTIALS__EXCHANGE__AUTH__SECRET_FILE`) is the path of a file holding the client secret that a self-hosted Claude Managed Agents server uses at the OAuth token endpoint, under the `oauth_exchange` model gateway supplier. It is required when `exchange.auth.type` is `client_secret_basic` or `client_secret_post`. Using `exchange.auth` also makes `exchange.client_id` required, and that key sits one level up, directly under `exchange`.

```yaml
inference:
  credentials:
    exchange:
      client_id: cma-server-client
      auth:
        type: client_secret_basic
        secret_file: /run/secrets/oauth-client-secret
```